Marek's research bot treats any reply that isn't finished as a failure and starts over, losing whatever the sandbox had built up.

In the Messages API, `stop_reason` `pause_turn` is a checkpoint after a batch of in-sandbox tool calls. The Claude Cookbook's agentic search loop (Python SDK, `claude-sonnet-5-5`) round-trips it in two ways. It persists the code-execution container so that state survives across turns, and it trims history from before the last server-side compaction.

```python
if getattr(response, "container", None) is not None:
    request["container"] = response.container.id
messages.append(
    {
        "role": "assistant",
        "content": [b.model_dump(exclude_none=True) for b in response.content],
    }
)
messages[:] = truncate_to_last_compaction(messages)
```

`request` holds the parameters for the next call, and `truncate_to_last_compaction` is the notebook's trimming helper. The loop returns on `end_turn`, calls again on `pause_turn` or `max_tokens`, and raises an error on any other stop reason or when `max_turns` runs out.